Military and Veteran Family Assistant, a Claude connector covering programs for military and veteran families, comes with notes written by the team that built it. According to its marketplace listing, when a user asks for the kind of help the connector covers, such as child care or jobs and training, Claude first loads those notes. The user can ask Claude what they say.